**How the model check and the prefix check interact under preserved thinking**

On the Claude API, the `signature` of a `thinking` block records the model that produced it and the conversation that preceded it. When a harness replays the block, two checks run in a fixed order. The *model check* asks whether the current model reads blocks from the producing model. The *prefix check* then asks whether everything before the block is unchanged.

A model that passes the first check on another model's block goes on to run the second. On 2026-10-14, blocks from Claude Sonnet 5.5 or Claude Haiku 5.5 were replayed to Claude Opus 5.5. With an unchanged history the API reported `[]`, meaning no findings. After an edit to the first user message, the result was a `prefix_binding_mismatch` drop. An upgrade therefore does not wash out an edit that was made before the switch: the newer model still judges the inherited block against the history it was produced under.

Downgrades behave differently because of the ordering. When an older model cannot read a block, the model check drops it, and the prefix check never sees it. A request that moves down to such a model and also edits earlier content reports nothing but `model_binding_mismatch`. This is true even when `prefix_mismatch_behavior` is `"error"`, the mode that otherwise rejects edited histories.

The concealment lasts for that request only. The edit remains in the history, and the next turn on Claude Fable 5.1 reports it as a normal prefix break: a 400 in `"error"` mode, or `prefix_binding_mismatch` in `"drop_block"` mode.